A team lead at a small logistics startup tried an early version of a GitHub tool that lets Claude answer questions and change code in pull requests and issues. Before building habits around it, she wanted to know where it was headed. The document that answers this is ROADMAP.md in Anthropic's GitHub repository anthropics/claude-code-action. Titled "Claude Code GitHub Action Roadmap", it was written for the beta of the Claude Code GitHub Action and outlined the path to `v1.0`.

Two caveats limit how she should read it. The roadmap says its items "are not necessarily in priority order", so the first entry was not necessarily the first to be built. It also calls itself the maintainers' current vision for reaching `v1.0`, subject to change based on user feedback and development priorities.